Two or three workflows are all a team needs to identify at the start of a Claude Cowork rollout, provided the win in each is clear enough that the people involved want to encode it. Skills and plugins wait until later. The step being taken is from asking Claude questions (Level 0) to giving Claude a real folder of work and receiving a finished deliverable (Level 1), and only a handful of people need to make it. Anthropic's guide "Deploying Claude across your organization" sets this as the goal of its getting-started phase.